`anthropic.BetaManagedAgentsUserToolConfirmationEventParams` is the beta struct in the Anthropic Go SDK that answers a paused Claude Managed Agents tool call. Fill `ToolUseID` with the paused event's own `current.ID` and `Result` with allow or deny. A pointer to it goes in the `OfUserToolConfirmation` field of a `BetaManagedAgentsEventParamsUnion`, and it is sent from inside the stream loop.

```go
if _, err := client.Beta.Sessions.Events.Send(ctx, session.ID, anthropic.BetaSessionEventSendParams{
    Events: []anthropic.BetaManagedAgentsEventParamsUnion{{
        OfUserToolConfirmation: &anthropic.BetaManagedAgentsUserToolConfirmationEventParams{
            ToolUseID: current.ID,
            Result:    result,
        },
    }},
}); err != nil {
    panic(err)
}
```